The ppt-template-creator skill in Anthropic's anthropics/financial-services repository follows a seven-step workflow for turning a PowerPoint template into a reusable skill:

1. The user provides a template, either .pptx or .potx.
2. The template is analyzed to extract layouts, placeholders and dimensions.
3. The `skill-creator` skill sets up the skill structure.
4. The .pptx is copied to `assets/template.pptx`.
5. SKILL.md is written with the PowerPoint-specific details.
6. A sample presentation is generated to validate the skill.
7. The `skill-creator` skill packages everything into a .skill file.